**Q: I assumed text blocks in a deployment's initial user message carry a title and some context next to the words. Is that how the Anthropic Terraform provider shows them in `anthropic_beta_deployments`?**

No, a text block is simpler than that. In the `anthropic_beta_deployments` data source, `items.initial_events.user_message.content.text` has exactly one attribute: a read-only String named `text`, which holds the text content. The `title` and `context` attributes that you have in mind belong to the `document` block, a sibling of `text` and `image` under `content`. Because the block and its only attribute share a name, the full path to the words ends in `content.text.text`.